Adding a single field to an order form took Tomás, a developer at a furniture retailer, most of a day. The typing was quick. The hours went to working out everything the field touched.

Anthropic's article on the key benefits of agentic coding names this cost cognitive overhead and credits the speed of AI coding agents to eliminating it in complex codebases. A simple feature, it notes, might touch dozens of files: the API endpoint, data models, validation logic, database queries, frontend components and tests. According to the article, agentic systems trace how a user action flows from the frontend through API layers to database queries and back. They identify every location where a data structure change needs to propagate, and they understand which tests need updating when an API contract changes. The article says agents complete in minutes the investigation that takes a developer hours.